Where does an alert threshold or an output format belong in a team using Anthropic's oncall-kit? It belongs in the repository, added by pull request, because the kit treats thresholds and formats as policy. The skills (markdown files instructing Claude on one job each, such as triaging an alert) and `ONCALL.md` carry the *how*. That leaves only timing and location, the *when and where*, for the short standing instructions pasted into the channel, which the kit calls routines and deliberately keeps thin.